**How do I read errors.jsonl after several resumes?**

*Inherited a Claude app eval. One case shows up twice in `errors.jsonl` and also has a normal row in `results.jsonl`. Which one do I believe?*

Believe the row in `results.jsonl`. The errors sidecar is append-only across resumes, and a `(case, rep)` pair, meaning one case at one repetition, appears there once for every failed attempt. Two lines mean two failed attempts. The later success in `results.jsonl` supersedes those error rows.

The old lines are still useful. An error row carries the attempt's `model` and `usage` when the call completed, and that usage counts in spend accounting. So take the outcome from `results.jsonl`, and keep the error rows when you total what the run cost.